**Finding pre-built skills before writing one**

Before authoring a new skill for Claude, a team can check whether a pre-built one already exists. Anthropic's financial industry guide suggests a place to look: a public collection of skills that members of the community have contributed. That collection is Anthropic's Claude skills catalog, which the guide calls "useful for finding pre-built skills before authoring your own."